The **Requests inspected (%)** value controls what share of traffic Inference hooks (Claude Enterprise) send to your AI security server. It lives under **Rollout** and goes from 0, which turns inspection off, to 100, which inspects everything. A request rolls a single time for its whole conversation turn, so some turns of one conversation may be inspected and others skipped. Requests and files that aren't sampled proceed with no inspection, and setting failure handling to **Block the request** doesn't stop them.